For multidisciplinary work in biology, chemistry or clinical research, Claude offers the **Claude Science: Life sciences** plugins. Researchers in other disciplines are covered as well, because the plugin named **Claude Science** works in any research field. These plugins are part of Claude Science, the beta scientific research feature for users on Pro, Max, Ultra, Team and Enterprise plans.